**Load-bearing guardrails in `/employment-legal:customize`**

The `customize` skill in Anthropic's employment-legal plugin (anthropics/claude-for-legal) names three guardrails as load-bearing and tells Claude not to remove them: the pre-flight citation check, source attribution tags, and `[verify]` tags on cited statutes. The `[review]` flag is also called load-bearing, but it is handled differently. Claude may adjust it only after explaining the trade-off to the user.